`inference.credentials.env.var` and `inference.credentials.azure.scope` each complete one model gateway credential supplier on a self-hosted Claude Managed Agents server with `inference.provider: gateway`. The first is required when `inference.credentials.supplier` is `env`, and it names the environment variable holding the key. The second is required when the supplier is `azure`. Its value is the application ID URI or application ID of your gateway's app registration, followed by `/.default`.

```yaml
inference:
  credentials:
    supplier: azure
    azure:
      scope: "<application-id>/.default"
```